**Q: Several tool outputs from one Claude reply. One message each, or bundled?**

Bundle them. Gather every `tool_result` block that answers the same assistant turn into one list, then add that list to the conversation as a single message with the role `user`. The Claude Cookbook notebook "Extended thinking with tool use" does this with the Anthropic Python SDK and Claude Sonnet 5.5:

```python
full_conversation.append({"role": "assistant", "content": response.content})
# tool_results is a list with one tool_result block per tool_use block
full_conversation.append({"role": "user", "content": tool_results})
```

Each block in the list still identifies the call it answers through its `tool_use_id`, which matches the `id` of a `tool_use` block. The assistant turn goes in first, unchanged and including its thinking blocks, and the user turn with all the results follows it.